When a change to a Model Context Protocol extension breaks compatibility, the changed extension cannot keep its old name. An extension known as `io.modelcontextprotocol/oauth-client-credentials` would, after such a change, be named something like `io.modelcontextprotocol/oauth-client-credentials-v2`. That name is the extension identifier, the key under which clients and servers advertise support in their `extensions` capability map. The rule that breaking changes MUST get a new identifier comes from SEP-2133 (Extensions), created on 2025-01-21, a Final proposal that does not reflect later protocol changes.